**Q: What flags does tfcompat take? And I heard the work directory path has to be short. Is that true?**

It's true. `tfcompat`, the breaking-change tool in anthropics/terraform-provider-anthropic, has two forms:

```
tfcompat [-json] [-terraform PATH] [-work DIR] [-seeds FILE] OLD NEW
tfcompat serve CHECKOUT
```

The first form compares a provider built from checkout OLD with one built from checkout NEW, and it accepts the optional `-json`, `-terraform`, `-work` and `-seeds` flags. The second form, `tfcompat serve`, takes one checkout and is what you run when reproducing a finding. Keep the path you pass to `-work` short, because the Unix sockets in that directory must stay under about 100 bytes.